After reading a triage of a knockoff sneaker design, an in-house lawyer at a footwear brand asks what she should actually do on Monday. The memo template of the infringement-triage skill in Anthropic's ip-legal plugin (claude-for-legal repository) answers under "Recommended next steps," which has four slots.

The first is a formal opinion from counsel, or routing to the IP OC named in the practice profile, the file written by the plugin's cold-start interview. The second is evidence preservation and a hold, if a litigation clock is running. The third is fact development needed before a decision, such as access logs, prosecution history, market studies or survey evidence. The fourth applies if the posture is to assert: routing per `## Enforcement posture` in `~/.claude/plugins/config/claude-for-legal/ip-legal/CLAUDE.md`. The triage itself reaches no conclusion on infringement.